A summer camp's activity planner labels everything in its job queue with a tag, so agent sessions get stored as `week3-sesn_011CZx...`. Later, the worker that collects finished activity schedules feeds this tagged string into its file listing and does not get the schedules.

The Files API validates the prefix of `scope_id`, the parameter that narrows a listing to one Claude Managed Agents (beta) session. The value must be the session ID exactly as `sessions.create()` returned it, for example `sesn_011CZx...`. Keeping the label in a separate field leaves the ID intact. In TypeScript (`@anthropic-ai/sdk` >= 0.88.0):

```ts
const job = { label: "week3", sessionId: session.id };

for await (const f of client.beta.files.list({
  scope_id: job.sessionId,
  betas: ["managed-agents-2026-04-01"],
})) {
  console.log(job.label, f.filename);
}
```

The `betas` entry is required too, since `client.beta.files` does not add that header by itself.